**Q: My understanding is that Kai's complaint about CTEM is that it relies on people to carry it out. Do I have that right?**

You do. Continuous Threat Exposure Management (CTEM) is the security industry's process of identifying, prioritizing, validating, and remediating exposures, and it is the industry's answer to the backlog of findings. The claude.com case study on Kai, a cybersecurity startup that builds on Claude, argues that CTEM was designed to close the gap with attackers but was also designed to be executed by humans. As a result, every phase that depends on human investigation or coordination becomes a bottleneck. While the cycle is stalled, the vulnerability remains exploitable, and a process measured in weeks never catches attackers who move in hours.